**Q: Before paying to test Claude model and effort combinations against my eval, what should I measure?**

Run a round-0 diagnostic. In an eval-driven search for a cheaper Claude configuration, the candidates form a grid with model tiers as rows and effort notches as columns. The diagnostic comes before any money goes into that grid, and it gathers three signals about the workload: output-token share (how much of the token traffic is output), turns per task, and effort sensitivity (how much results move when effort changes). Together they suggest which region of the grid probably holds the cheapest configuration that clears your quality floor. Use them to decide where repeat runs get budgeted; the search's starting cell does not depend on them.